Three bakeries have volunteered to pilot a wholesale-order assistant in which each shop pays for its own Claude usage. The developer registered the app this week and wants those three owners, and nobody else, to try linking first. He has begun writing an allowlist in his own code.

The Claude Console already has that control. The product uses Linked billing, in beta on the Claude API, and every new app starts in testing. While it is in testing, only people on its **Test users** list can link it.

The three owners therefore need to be on the **Test users** list before the pilot begins, and so does any colleague who wants to try the flow. A fourth bakery that isn't listed can't link. That restriction holds until the app is live, which comes with publishing the app.